**Looping over Claude's chunks in a command-line Java program**

A small command-line program with no need for futures or callbacks can stay on the default client of the Anthropic Java SDK, which is synchronous. Its streaming call goes in the parentheses of a try-with-resources statement. Inside the block, `stream()` supplies the chunks and `forEach` visits them one by one. The resource being declared has the type `StreamResponse<RawMessageStreamEvent>`, imported as `com.anthropic.core.http.StreamResponse`.

```java
AnthropicClient client = AnthropicOkHttpClient.fromEnv();

// params is a MessageCreateParams
try (StreamResponse<RawMessageStreamEvent> streamResponse = client.messages().createStreaming(params)) {
    streamResponse.stream().forEach(chunk -> IO.println(chunk));
}
```